`system.message` has a timing property to plan for in Claude Managed Agents sessions with async tools (beta, header `managed-agents-2026-04-01`). When the client sends one along with a tool call's result, the system message can take effect first, before the agent has read the output of the script. Its wording therefore shouldn't assume that the agent has already seen that output.